A seller who asks Claude "who should I prospect this week" can receive a brief list, in ranked order, of the accounts and people to work during the week. Each name arrives with its own specific reason for making contact. This list is the output of `prospecting`, one of the seven sales skills in the Humantic AI plugin from the Claude marketplace.